**We have a parent org and a dozen child orgs. Do I need a separate API key for each one to check their Access Transparency logs?**

One key is enough. A Compliance API key belonging to the parent organization can read the transparency log of any enrolled child organization when you pass the `organization_id` parameter to select the child. The transparency log, currently in beta, is the signed, append-only record of Access Transparency events, and you read it with the same key and scope you use for the Activity Feed.

A shared key does not merge the logs, so verify each child separately with its own state. If you use a generic tlog-tiles client, wrap it so that it sends `organization_id` along with the `x-api-key` and `anthropic-version` headers.